Referees in an amateur football league dictate match reports, and a Rust service has Claude turn each one into fields for score, scorers and cards. The developer typed out by hand a long JSON description of the expected shape. Last week she added a field to her `MatchReport` struct and forgot to update the description.

Structured outputs on Claude Platform work with a JSON schema, which is a machine-readable description of the data's shape. The Anthropic Rust SDK can derive that schema from her own types, so the struct becomes the one place where the shape is defined. The capability comes from an optional build switch, the Cargo feature named `schemars`:

```bash
cargo add anthropic --features schemars
```

The SDK is in beta, which means minor releases before version 1.0 can include breaking changes.